**Reading a seasonally adjusted line**

The file `reference/seasonality.md` belongs to the inventory-planner skill of Anthropic's Small Business plugin (repository anthropics/knowledge-work-plugins). Besides setting out when to adjust orders for the season and when to ask the owner, it fixes how an adjustment is reported. Its sample line reads:

```
Compressor, 3-ton                SKU CMP-3T
  Current velocity   0.4/day (28d)
  Seasonal           1.9x — June ran 1.9x the spring rate last year
  Sizing at          0.76/day
  On hand            11 units, 14 days of cover at the seasonal rate
  Status             ORDER NOW
```

*Current velocity* is the unadjusted 28-day sales rate. *Seasonal* gives the multiplier together with its basis. *Sizing at* is the adjusted rate used for the order. *On hand* pairs the unit count with days of cover at the seasonal rate, and *Status* gives the verdict, here ORDER NOW.

Every seasonally adjusted line carries both the unadjusted and the adjusted rate, which makes the adjustment reviewable. An owner who finds 1.9x too high can object before the purchase order goes out.

Two further rules govern the figure in the Seasonal row. Factors above 3x or below 0.3x are shown to the owner and not applied silently, since extremes of that size usually trace to a promotion, a stockout or a one-time event in last year's data rather than a real season. The sample's 1.9x lies inside those limits. And where an item's own history is thin, the skill prefers a factor computed for its category, because year-ago numbers for a single SKU are noisy in a way that category numbers are not.